**Picking an advisor model for a Terraform-managed agent**

An advisor for a Claude Managed Agents agent cannot be just any model: it has to be permitted as an advisor for the agent's own model. With the Anthropic Terraform provider, the advisor is identified by its Claude model id in an optional string. The `anthropic_beta_agent` resource names that string `model` and offers it in two locations, `multiagent.multiagent_20261001.advisor.enabled` and `multiagent.coordinator.agents.advisor`.

```terraform
multiagent = {
  coordinator = {
    agents = [{ advisor = { model = var.advisor_model } }]
  }
}
```